**Sixteen tokens are enough for this test**

Sixteen output tokens sounds too few for a meaningful reply, but a test of thinking-block validity does not need a reply. On Claude Sonnet 5.5 and other preserved-thinking models, the Claude API has already decided whether replayed thinking blocks match their conversation by the time generation begins. Whatever text follows adds nothing to the result. That is the reason the default `max_tokens` cap in the Python script `drop_block_probe.py` is 16 when it resends captured requests, which still cost money on `/v1/messages`.